**File inputs as parameter metadata in MCP**

Declaring that a tool parameter takes a file adds metadata about that input parameter. The Model Context Protocol (MCP) File Uploads Working Group views its file input descriptors this way, and it wants their design to stay in line with the wider taxonomy of annotations. That goal of consistency is what ties the working group to the Tool Annotations Interest Group.